A user who asks Anthropic's Data Analyst plugin for SQL is meant to get more than the query. Alongside the full query in a SQL code block, Claude is told to explain briefly what every section or CTE (WITH clause step) does and to suggest how to adjust it for another time range, another granularity or extra filters. Notes on expected cost, partition usage and potential bottlenecks are added if relevant. These four deliverables make up the presentation step of the `/write-query` skill.